SPIRE needs three things in place to federate with Anthropic, assuming the deployment already runs the OIDC Discovery Provider. The `jwt_issuer` server setting must match the discovery URL. The workload that calls the Claude API must have a registration entry. That workload also needs a way to fetch a JWT-SVID, its SPIFFE identity as a signed JSON Web Token, with the Anthropic audience `https://api.anthropic.com`. Together these cover the SPIRE side of Workload Identity Federation.